A support engineer at a software company wants Claude to answer questions from her team's own product material, and she is looking for a worked example to learn from. The Retrieval Augmented Generation cookbook in Anthropic's claude-cookbooks GitHub repository addresses this goal. Retrieval Augmented Generation, or RAG, is the technique that the cookbook teaches for enhancing Claude's capabilities with domain-specific knowledge.

The cookbook lives at `capabilities/retrieval_augmented_generation` and has three parts:

- `guide.ipynb`, the main tutorial notebook
- `data/`, which holds data files for examples and testing
- `evaluation/`, which holds evaluation scripts that use Promptfoo

She can work through `guide.ipynb` to learn the method. When she wants to measure how well it performs, the instructions are in `evaluation/README.md`.